**Making a skill description specific and actionable**

To be specific and actionable, a Claude skill's description can do three things: state the skill's function, mention the file type involved, and quote the words people are likely to use. One sample that does all three says the skill analyzes Figma design files and produces developer handoff documentation, then tells Claude to use it when a user uploads .fig files or asks for "design specs", "component documentation" or "design-to-code handoff". Anthropic presents that sample as a good description in the "Planning and design" chapter (Chapter 3) of "The Complete Guide to Building Skills for Claude".